Reading her agent's logs, Hana notices that nearly every conversation opens the same way: Claude asks for the customer's record, waits, and only then starts working. The whole task is only a few calls long. The lever that fits is prefetch, in which the application gets that data ahead of time and includes it in the first turn, so the agent skips its first lookup. In the test from the Claude Cookbook on latency optimization for the Claude API (November 2, 2026), most of the p50 speed gain across models came from prefetch. On Opus 5.5 at low effort with fast mode, it cut median task time by about half a second, from 2.9s to 2.4s, a large share of the wait on such a short task. It also delayed the first token in that test, from 0.65s to 0.92s at p90.